After a long afternoon of calls, a management consultant suspects she left the clock going over lunch and may also have recorded one meeting twice. She wants to know whether she can check this and clean it up from Claude.

The Harvest plugin for Claude lists these time-tracking tools:

```
get_running_timer
get_time_report
list_time_entries
delete_time_entry
```

Going by their names, `get_running_timer` fits her question about the clock, `list_time_entries` fits the search for the duplicate, `delete_time_entry` fits removing it, and `get_time_report` fits a look at the report afterward. The plugin acts as the signed-in person, so it only sees or changes what her Harvest role and permissions allow, and a member cannot read another member's time.